**Q: Left, centered and right text on one line in `docx`. What's the mechanism?**

Tab stops. Give the Paragraph a `tabStops` array of `{ type, position }` objects, then separate the text segments with `\t`. The available tab types are `LEFT`, `CENTER`, `RIGHT` and `DECIMAL`, accessed through `TabStopType`. In the `docx-js.md` tutorial from the resume-generator demo of anthropics/claude-agent-sdk-demos, the positions are written as fractions of `TabStopPosition.MAX`:

```javascript
new Paragraph({
  tabStops: [
    { type: TabStopType.LEFT, position: TabStopPosition.MAX / 4 },
    { type: TabStopType.CENTER, position: TabStopPosition.MAX / 2 },
    { type: TabStopType.RIGHT, position: TabStopPosition.MAX * 3 / 4 }
  ],
  children: [new TextRun("Left\tCenter\tRight")]
})
```

That example places a left stop at one quarter of the maximum, a center stop at one half and a right stop at three quarters.